A ferry-booking company's mobile lead has one ticket left before the weekend, and it reads only: "Pick the oldest Claude phone apps we still support for staff." The company runs Claude Enterprise and encrypts its data with a customer-managed encryption key (CMEK), a key that the organization supplies itself.

Two version numbers settle the ticket: 1.260916 for Claude for iOS and 1.261123 for Claude for Android. From those versions on, chat search terms stay out of the request URL. Below them, the terms travel in the URL and might be recorded in logs outside the company's key.

She sets both numbers as minimums and adds one caveat. The versions concern chat search only. Search boxes that look up items such as projects, artifacts, or members by name still send the typed terms in the request URL.